**Order of operations when widening a plugin rollout**

Taking a Claude Enterprise plugin from a trial group to everyone needs two Plugins API changes: set the organization-wide value, then remove what the trial group holds. If you skip the second change, the trial members stay on their old value. A Pilot group left at `available` keeps the plugin as install-on-request even after you make it `required` organization-wide. The cause is the group installation setting, which replaces the organization-wide value for its members whether it is stronger or weaker.